**Q: I run `claude -p` in a nightly job, and one MCP tool asks for confirmation with a form. I figured Claude would hold the request until someone answers it. Same question for Cowork.**

Don't count on an answer in either case. That form is an elicitation request, the Model Context Protocol (MCP) mechanism for asking the person using Claude for input during a tool call. In Claude Code's non-interactive mode (`claude -p`) and in scheduled or unattended runs, nobody is there to answer it. In Cowork where it's separate from chat, don't expect these requests to appear. This holds on specification version 2026-07-28, so design the tool to handle a request that goes unanswered.